CoDesign comes with a built-in editor, according to the plugin's listing in the Claude marketplace. The listing says that every design opens in this editor, and it gives manual fixes as the purpose. An AI agent such as Claude Code, Codex or PI can produce a design with the plugin, and a person can then correct it by hand.